Months ago, a university IT manager stopped staff from adding their own plugin sources in Claude Desktop. Several researchers had already added some, and those kept delivering installs and updates. He had been asking people to remove them by hand.

His third-party (3P) setting now covers that gap. Claude Desktop v2.16120.0 (2026-09-29) changed `userPluginMarketplacesEnabled`. Previously, `false` only blocked adding plugin marketplaces. With the change, `false` hides marketplaces that the organization did not provision, refuses installs and updates from them, and tells Code and Cowork sessions not to load their plugins. He keeps the key at `false` and updates the computers to v2.16120.0 or later. If a lab relies on a plugin from a marketplace it added itself, the organization has to provision that marketplace.